**`on_hold` and the per-customer lock**

`on_hold` (`onHold` in TypeScript, Java and PHP; `OnHold` in C# and Go) is a flag on the stored tokens in Anthropic's full Linked billing refresh sample (Claude Platform OAuth, beta). In Python:

```python
on_hold: bool = False  # True: the refresh token might have been used
```

The sample sets it before the refresh token leaves the process, so a crash can't cause a second send. A lock per customer is held from reading the stored tokens until the new ones are saved. That lock doesn't extend to other replicas; you add a shared one.